Every month, a dental clinic asks its marketing consultant, Rafael, whether its position in search results is improving compared with nearby practices. A one-time lookup won't answer that, because he needs to follow the same phrases and rivals over time. The Ubersuggest plugin for Claude lists projects and rank tracking among its features. According to its marketplace listing, users can create projects, add tracked keywords and competitors, check ranking positions over time and review suggested SEO opportunities. The tools include `create_project`, `get_project`, `add_project_keywords` and `add_project_competitors`. With his Ubersuggest account connected, Rafael can ask Claude to create a project for the clinic, add the keywords and competitors to follow, and later check positions. The listing states that the connector never deletes projects.